**How would a sales team use Claude Tag in its deal channels?**

Claude Tag, which is in beta, acts like a shared teammate in every deal channel, as Anthropic's Claude for sales page describes it. You tag @Claude to catch up on where deals stand, to pull what the customer asked for on the last call, or to draft mutual action plans. Sellers and managers work from the same context. Bigger jobs, such as a quarterly business review, run in the background and can be shared in a thread.